From memory, a contractor on a dog-grooming scheduler types `environmentId:` and `async_tools:` into the PHP call that should launch a run of the Claude agent. He is unsure of both spellings.

A run in Claude Managed Agents is called a session, and the quickstart call in the PHP SDK's beta namespace uses four named arguments, spelled as follows:

```php
$session = $client->beta->sessions->create(
    agent: ['type' => 'agent', 'id' => $agent->id, 'version' => $agent->version],
    environmentID: $environment->id,
    asyncTools: ['type' => 'enabled'],
    title: 'Fix reminder emails',
);
echo "Session ID: {$session->id}\n";
```

`agent:` refers to an agent that was created beforehand. `environmentID:` ends in a capital `ID` and takes the ID of an existing environment. `asyncTools:` is set to `['type' => 'enabled']`, and `title:` is a text label. The returned object exposes its ID as `$session->id`, which later calls such as `$client->beta->sessions->events->send()` take.